Before inserting an operator instruction into a Claude API transcript, look at its neighbors. On the left there must be something, and that something is either a `user` message or an `assistant` message whose ending is server-tool use. An ordinary assistant reply does not qualify. On the right there is either nothing or an `assistant` turn. The first slot, `messages[0]`, is never allowed, since opening instructions are the job of the top-level `system` field. These are the placement rules for a mid-conversation `role: "system"` message, a feature limited to supporting models (not Claude Sonnet 5) and platforms.